Re-processing a whole response is avoidable when a Messages API stream from a Claude 4.5 or earlier model breaks partway. Whether the cause was a timeout, a network issue or some other error, the content already received can be kept and only the rest requested. Two limits apply: an unfinished tool use or thinking block cannot be salvaged in part, and an interrupted stream with structured outputs or strict tools has to be dropped and sent again. The technique is known as resuming from where the stream was interrupted.